**The two-step start of Claude Managed Agents in Java**

Claude Managed Agents separates what an agent is from each run of it. The agent is a reusable, versioned object that holds the model, the system prompt and the tools. A session is a run that refers to an agent that already exists. In the Java SDK, the smallest working flow therefore takes two calls: `client.beta().agents().create(...)` first, and `client.beta().sessions().create(...)` second.

The first call receives an `AgentCreateParams` object from the package `com.anthropic.models.beta.agents`. Its builder collects a display name, a model, a system prompt and tools. A coding helper could use `.name("Coding Assistant")`, `.model(BetaManagedAgentsModel.of("claude-opus-5-6"))` and `.system("You are a helpful coding assistant.")`, followed by `.addTool(...)` and `.build()`. The model ID is wrapped by `BetaManagedAgentsModel.of`.

The second call receives `SessionCreateParams`, which lives in `com.anthropic.models.beta.sessions`. Here `agent` is the result of the first call and `environment` is an environment created earlier:

```java
var session = client.beta().sessions().create(SessionCreateParams.builder()
    .agent(BetaManagedAgentsAgentParams.builder()
        .id(agent.id())
        .version(agent.version())
        .build())
    .environmentId(environment.id())
    .asyncTools(BetaManagedAgentsSessionAsyncToolsEnabledParams.builder().build())
    .title("Quickstart session")
    .build());
System.out.println("Session ID: " + session.id());
```

Four builder methods describe the run. `.agent(...)` names the agent, in this case by both ID and version through `BetaManagedAgentsAgentParams`. Despite its name, that class belongs to the `sessions` package and is not found under `agents`. `.environmentId(...)` selects the environment, `.asyncTools(...)` enables async tools, and `.title(...)` labels the session. The returned object exposes its identifier through `session.id()`.